`bedrock-mantle` is the Amazon Bedrock offering that serves Claude's Messages API. Its host and path are:

```
bedrock-mantle.{region}.api.aws
/anthropic/v1/messages
```

The matching SDK client is `AnthropicBedrockMantle`. Requests authenticate with AWS IAM (SigV4) or with an Amazon Bedrock API key. The `anthropic-beta` header works on this offering for the beta features that Amazon Bedrock supports.